**Flags of `get-web-identity-token` in a federation check**

`get-web-identity-token` is the `aws sts` subcommand that produces the JWT for verifying Workload Identity Federation (WIF) between AWS and the Claude API. Run it from inside the workload. Its flags set the region, the Anthropic audience, the RS256 signing algorithm and a 300-second duration, while `--query WebIdentityToken --output text` prints the token. Exchange that JWT directly with the Claude API and inspect the response.

```bash
JWT=$(aws sts get-web-identity-token \
  --region us-east-1 \
  --audience "https://api.anthropic.com" \
  --signing-algorithm RS256 \
  --duration-seconds 300 \
  --query WebIdentityToken --output text)
```